Session and message counts that move up or down, a higher chat count in user activity, and changes in other counts are all possible effects that Anthropic listed on Nov 20, 2026. It directed readers to the release note to see each field that changes. These effects come from the new way of counting sessions for Chat and Cowork unified in the Claude Enterprise Analytics API.